**Q: Does prompting for fewer output tokens on the Claude API only affect the bill, or does it change how fast the product feels?**

Both. Output tokens are the latency lever as well as a cost lever, because streamed tokens are directly perceived latency. If your product is latency-bound, meaning response time is the limiting constraint, move output-token prompting higher in priority. One customer self-reported output-token cuts of about 11% with quality flat or up. That number is a practitioner report, not a benchmark measurement, so measure the effect on your own eval. If you get there with brevity caps, remember that they shorten replies, and report the median reply-length change alongside the saving.